With API key authentication, `ANTHROPIC_WORKSPACE_ID` has no effect on the headers that the Anthropic C# SDK sends to the Claude API: a value can be set and no header results from it. The header `anthropic-workspace-id` can instead be stated outright in `ExtraHeaders`, the dictionary of additional request headers in `ClientOptions`.

```csharp
using System.Collections.Generic;
using Anthropic;
using Anthropic.Core;

AnthropicClient client = new(new ClientOptions
{
    ExtraHeaders = new Dictionary<string, string> { ["anthropic-workspace-id"] = "wrkspc_..." },
});
```